**`@` paths, pasted images and pipes in Claude Code**

Claude Code offers three ways to hand Claude actual material. Typing `@` followed by a path includes that file's contents in the message. Pasting an image into the prompt gives Claude a screenshot of a design or an error. Piping from the shell passes command output along with a question:

```bash
cat error.log | claude -p "what's going on here"
```

When you already have the file, image or output that Claude needs, using one of these methods is better than describing the material in your own words.